Useful lessons keep surfacing during a game studio's Claude Code sessions, yet nobody writes them down afterward. The studio's tools lead also spends time hand-configuring each developer for the module they work on.

Hooks, scripts that run at key moments, address both problems. Anthropic observes that most teams think of Claude Code hooks as scripts that prevent Claude from doing something wrong, but says their more valuable use is continuous improvement. A stop hook can reflect on what happened during a session and propose updates to CLAUDE.md, the context file Claude reads at the start of every session, while the context is still fresh. A start hook can load team-specific context dynamically, so every developer gets the right setup for their module without manual configuration. This is what Anthropic means when it says hooks make the setup self-improving.